**Quick one: how long after something happens can I read it from Claude's Compliance API? I'm sizing an alert delay.**

Budget 1 minute. The Activity Feed, which the Compliance API serves at `/v1/compliance/activities`, indexes events before they can be queried, and the documented lag is that an activity becomes queryable within 1 minute of occurring. A request sent before that minute is up may not include the newest events yet.

Security posture activities are the exception. They can take longer than 1 minute to become queryable, so a delay built on the 1-minute figure alone doesn't cover them. If you poll by time range, keep the upper bound `created_at.lt` at least 1 minute in the past.